Approval for a paused tool call in a Claude Managed Agents session doesn't have to come from the process that is currently running. A second client may have answered, or the same process may have answered before it restarted. The reference custom tool loop in TypeScript (beta sessions API) accepts either, because its rule ignores the sender: whichever `user.tool_confirmation` event for that call is processed first decides the outcome.